A note that appears above the Claude Code prompt, pointing out something you might have missed, comes from a side agent. The feature is called You should know, and it stays off until you turn it on. To stop the notes later, run `/plugin` and disable the built-in mod (a plugin included with Claude Code) that provides them, `cc-plugin-you-should-know`.